**Exercise: four faults in a Go function that collects a streamed Claude reply**

The snippet below is meant to stream a response from the Claude API with the Go SDK and end up with the full message. Here `params` is an `anthropic.MessageNewParams`. Find the four faults before reading the answers.

```go
stream := client.Messages.NewStreaming(ctx, params)
message := anthropic.Message{}
for stream.Next() {
    message.Accumulate(stream.Current())
}
final := stream.GetFinalMessage()
```

**Answers**

1. *The stream is never closed.* The pattern places `defer stream.Close()` directly after `client.Messages.NewStreaming(...)`, ahead of the `for stream.Next()` loop that reads events one by one through `stream.Current()`.
2. *An error value is thrown away.* `message.Accumulate`, which adds an event to the message under construction, returns an error. The loop has to test it on every event.
3. *Nothing asks the stream whether it failed.* Streaming errors are read from `stream.Err()`, and the place for that call is just after the loop ends.
4. *The last line calls a method that doesn't exist.* The stream returned by `NewStreaming` in Go has no `GetFinalMessage()`. Accumulation is the way to obtain the complete message, and the snippet already has the variable for it.

The corrected version reads:

```go
stream := client.Messages.NewStreaming(ctx, params)
defer stream.Close()
message := anthropic.Message{}
for stream.Next() {
    if err := message.Accumulate(stream.Current()); err != nil {
        log.Fatal(err)
    }
}
if err := stream.Err(); err != nil {
    log.Fatal(err)
}
```

At the end of this code, the complete response is in `message.Content`.